**Q: Where can I read why the MCP transports group decided something, or what was said at a past meeting?**

Both kinds of record live in the GitHub repository of the Model Context Protocol (MCP) Transports Working Group, `modelcontextprotocol/transports-wg`, in two separate directories:

- `proposals` holds proposals and decision records: https://github.com/modelcontextprotocol/transports-wg/tree/main/proposals
- `meetings` holds meeting notes: https://github.com/modelcontextprotocol/transports-wg/tree/main/meetings

For a past decision, start in `proposals`, because decision records are filed there alongside the proposals themselves. That directory also keeps the supporting material that the group uses for validation and guidance. When you want an account of a meeting, `meetings` is the directory to open.